`{"type": "none"}` is the `tool_choice` value that means Claude cannot use tools in a Claude API request. It is untouched by the restriction on forced tool use, under which models such as Claude Fable 5.2, Claude Opus 5.5 and Claude Sonnet 5.6 return a 400 for the `any` and `tool` values. The default value, `{"type": "auto"}`, where Claude decides for itself, is equally unaffected and works on those models too.

```json
"tool_choice": {"type": "none"}
```